Rafael works in operations and never opens a terminal. His developer colleagues use Claude Code through the company's Google Cloud project, and he would like to run Claude Cowork sessions under that same arrangement.

Claude Desktop is the app he needs. It can use Claude models through the same Google Cloud project as Claude Code on Claude Models on Google Cloud (Google managed), and Claude Cowork sessions run in that app. Google Cloud bills what he sends from Claude Desktop as Agent Platform usage.

An IT administrator usually deploys Claude Desktop to every device, so Rafael's first step is to ask whether his company's administrator has already done so. If not, it can be tried on a single device by filling in the values by hand, including the project ID and region, under Developer → Configure Third-Party Inference….